Before rolling a vulnerability scanner out to his team, a DevOps engineer audits everything it installs. He spots a weakness in one of its hooks and needs to know whether that counts as a security bug in the product or falls outside what the vendor accepts.

It counts. The security policy of the Claude Security plugin for Claude Code defines what is in scope for a security report: a vulnerability in the plugin's own code. The policy names five parts of that code: its scripts, its workflow, its skills, its agent definitions, and its hooks. A flaw in a hook is therefore in scope, as a flaw in any of the other four would be. He reports it privately through Anthropic's responsible disclosure program, not in a public GitHub issue.